**An agent keeps asking for the floor plan**

A museum's exhibit-planning tool runs on Claude Managed Agents, and the developer has been pasting room measurements into the chat by hand because the agent can't see the floor plan or the loan inventory. Both files can go to Anthropic's Files API once, which returns a `file_id` for each.

Managed Agents accepts those uploads by two routes. The first attaches the file as a session resource: it is mounted in the session's sandbox under `/mnt/session/uploads`, and the mount is read-only, so the agent can open the inventory but can't overwrite it. The second puts the `file_id` in an `image` or `document` block of a `user.message` event, so the floor plan arrives as part of a curator's message. Anything the agent produces for download belongs in `/mnt/session/outputs/` instead.